**Intake triage: four access requests for Claude from Google Cloud teams**

An administrator of an Anthropic organization sorts requests for Workload Identity Federation (WIF), which lets a workload swap its own identity token for short-lived Claude API access.

**Request 1: "We use Claude Models on Google Cloud (Anthropic managed). Please federate us."**
Closed with no action. That offering needs no WIF setup, and the team authenticates with its Google Cloud credentials.

**Request 2: "Our Compute Engine instance runs as the default service account."**
Returned to the team. Compute Engine is a supported home for the workload, alongside Cloud Run, Cloud Functions, App Engine and Google Kubernetes Engine (GKE). The prerequisite, however, is a user-managed Google service account attached to the workload, not the Compute Engine default service account.

**Request 3: "Our App Engine app has its own user-managed account. Can our developer finish the setup?"**
Approved on one condition. Whoever does the Anthropic half needs permission in the Claude Console to create service accounts, federation issuers and federation rules for the organization.

**Request 4: "Our GKE pods have Kubernetes service accounts only, and we'd like to keep it that way."**
Rerouted. Binding a Kubernetes service account to a Google one is not mandatory. The pods can use a projected `serviceAccountToken` volume together with the cluster's own OpenID Connect (OIDC) issuer, `https://container.googleapis.com/v1/projects/PROJECT/locations/REGION/clusters/CLUSTER`. This is a cluster-specific issuer in place of `accounts.google.com`, so the team follows the WIF with Kubernetes pattern.